**Decision guide: giving a Claude Code or Agent SDK agent access to GitHub, databases and internal APIs**

An agent built on Claude Code or the Agent SDK usually needs more than the Claude API. It may have to authenticate to git repositories, databases or internal APIs. Two main approaches grant that access while the secrets stay away from the agent: custom tools and traffic forwarding.

**Why the Claude API setup doesn't carry over.** Setting `ANTHROPIC_BASE_URL` sends Claude API calls to a proxy that reads and modifies them in plaintext. Requests to GitHub, npm registries or internal APIs over HTTPS are often encrypted end-to-end. Sending them through `HTTP_PROXY` doesn't change that, because the proxy sees an opaque TLS tunnel and has no way to add credentials.

**Choose custom tools when you want to avoid TLS interception.** You expose an MCP server or custom tool that passes requests to a service outside the agent's security boundary, where a proxy injects the credentials. A git MCP server, for example, takes commands from the agent and hands them to a git proxy on the host, which authenticates before it contacts the remote repository. The external service makes the authenticated request directly, and the agent sees the tool interface only.

**Choose traffic forwarding when you don't want to write tools.** This requires a TLS-terminating proxy, which decrypts traffic, inspects or modifies it, and re-encrypts it before forwarding. It works for any HTTP-based service. The cost is added complexity around certificate management.

| | Custom tools | Traffic forwarding |
| - | - | - |
| TLS interception | Not needed | Required |
| Tools to write | An MCP server or custom tool | None |
| Certificate management | Avoided | Added complexity |